**Capable models still benefit from design direction**

Strong ability to build a web app does not guarantee a memorable look. Claude Opus 4.5 and Claude Opus 4.6 can produce complex, real-world web applications with strong frontend design, yet a request that carries no guidance may come back with stock patterns, the style users have labeled "AI slop." The fix is a system prompt addition that pushes toward creative, distinctive results meant to surprise and delight. Anthropic publishes a sample of such text, wrapped in tags named `<frontend_aesthetics>`.